After spotting a kind of ticket that a classifier on a Claude model such as `claude-haiku-5-5` might label wrongly, a developer can start by editing the prompt. The edit might be a rule stated outright, like how to rank competing intents, or a sample ticket shown with the handling it should receive. Either one tells Claude what to do in that scenario. This practice is accounting specifically for expected edge cases through explicit instructions or examples.